**Q: Am I right that any figure in Claude for Manufacturing's short report summary should also be on the full report page?**

Yes. When a Claude for Manufacturing skill has written the full report page and replies with a short summary, the plugin's shared reply rules say that "Every number in the summary is one the page prints." The same rules keep tables, logs and methods out of the summary, since those are on the page. An exception or a decision is given as the thing and its number, and the explanation is left on the page. Someone who wants the reasoning behind an exception opens the URL or file path that the summary gives.